**Q: When the `anthropics/healthcare` fraud-detection skill wraps up, what is Claude supposed to report back to me in the chat?**

Anthropic's skill has a "Relay" step that defines the summary. Claude is told to pass along the ranked referrals from the workflow result, each with its NPI (the provider identifier), schemes, exposure $ and confidence, plus the total exposure. Wherever the result cites numbers, Claude relays it verbatim. If the result's `meta.disclaimer` field is set, Claude is to surface it. The step also carries a prohibition: the summary may not add any dollar amount or rule that the deterministic floor did not produce. The floor is the skill's zero-model detection stage, which does the detecting while the model judges and narrates on top.